The sales team at a flooring wholesaler uses Claude with its quoting tools every day, and now the warehouse wants a similar link. The engineer's instinct is to open the old project folder, edit the settings, and run the same commands again. That puts the working setup at risk.

With a Claude Enterprise MCP tunnel on Kubernetes, leave an existing install as it is. Two habits protect it:

* **A different install name.** Reusing the name can replace the tunnel stack that is running. The setup steps call the install `mcp-tunnel`. If a stack already runs in that namespace, choose another name containing `mcp-tunnel`, such as `mcp-tunnel-warehouse`, and use it throughout the new install, including as the namespace.
* **A new directory.** Write the new `values.yaml` somewhere fresh, so the sales install keeps its files.